When a subagent's tool call in Claude Code never turns into a long server-run job, check these points, which apply outside the cloud. Is the subagent a fork? Was it started by something other than the main conversation? Is the session non-interactive, outside a terminal, not fetching feature flags, or older than v2.1.331? Is the Model Context Protocol (MCP) server defined in that subagent's own file? A yes to any of them rules out an MCP task. The only other eligible origin is the main conversation itself.